# Lecture notes: shifting Claude costs to the customer

Without Linked billing, a developer who embeds Claude in a product carries the cost of customers' usage. Linked billing, a beta feature of Claude Platform OAuth, changes this for customers with their own Claude organization: their usage in the product can be charged there. The design targets products whose users are mostly Claude Platform customers, such as a firm that already pays Anthropic for its own usage.

**Authority to charge.** Billing a linked customer is reserved for the app's operator service account, a non-human account inside the developer's Claude organization. A customer's own OAuth access token is treated as that account, but a request sent with it can charge only the customer it belongs to.

**Protection for the payer.** The customer may set a monthly spend cap for the developer's app. Separately, the customer's organization has a monthly spend limit. Hitting either one causes the Claude API to refuse requests billed to that customer.

**Model coverage.** The 5-numbered models are `claude-fable-5`, `claude-fable-5-1`, `claude-fable-5-2`, `claude-mythos-5`, `claude-mythos-5-1`, `claude-mythos-5-2`, `claude-opus-5`, `claude-opus-5-5`, `claude-opus-5-6`, `claude-sonnet-5`, `claude-sonnet-5-5`, `claude-sonnet-5-6` and `claude-haiku-5-5`. The 4-numbered ones are `claude-opus-4-8`, `claude-opus-4-7`, `claude-opus-4-6`, `claude-opus-4-5-20251101`, `claude-sonnet-4-6` and `claude-haiku-4-5-20251001`. `claude-mythos-preview` is supported too.

**Exercise.** A developer holds customer A's access token and tries to charge customer B for a `claude-haiku-5-5` request with it. Is that possible?

**Answer.** It is not. The model is supported, but A's token can bill only A. Charging B takes the operator service account or B's own token.